**Two rules for feature `status` under EFS**

A feature's `status` in `programs.efs.features` doesn't move in lockstep with a customer's overall Enterprise Frontier Safeguards (EFS) status on Claude Platform. After Anthropic approves a customer that the platform marked, `data_retention_exemption`, `cmek`, `storage`, and `human_review_exemption` usually become `active` within seconds, though a few minutes is possible. A feature can also become `inactive` while `programs.efs.status` (`Programs.Efs.Status` in C# and Go) still reads `active`. The overall value on the user profile is therefore not enough to tell which features are available.